At a bike-share operator, large dock photos go through the Claude API without complaint, while large screenshots from the fleet-dashboard agent fail. The developer wants one rule for pictures that are too big, but the outcome depends on the case:

- By default, Claude resizes an oversized image, and the coordinates it returns refer to the resized version.
- An image block that opts into the oversized-image error is rejected instead, with a 400 `invalid_request_error`.
- An image beyond the API's request limits, such as 8,000 px on the longest side, fails with a validation error.
- Screenshots and zoom images returned in a `tool_result` to the computer use and browser use toolsets are never resized; one that exceeds the model's limits gets a validation error, so resize it in your application first.

The opt-in looks like this:

```json
{
  "type": "image",
  "source": { "type": "base64", "media_type": "image/png", "data": "..." },
  "transformations": { "oversized_image": "error" }
}
```